The Skills API, which creates and manages Agent Skills on Claude Platform, is out of beta and requires no beta header. Moving off the `skills-2025-10-02` header is optional. A request that still includes it continues to work and continues to receive the beta response shapes. Once the header is removed, the request gets the new shapes instead, with fields such as `display_name` and `latest_version_id`.